**Q: I've gone through the whole Claude Code category on the Config page. That's everything that governs Claude Code, correct?**

It isn't. In Claude for Government, settings in other Config categories govern Claude Code too. One is **Scheduled tasks** under Product availability, which is on by default. Turning it off also turns off scheduling in Claude Code, such as `/loop`. Another is **Member-added connectors** under Integrations, on the **Connectors** card. It decides which connectors members can use in Claude Code beyond web search and the ones you add: **None** (the default), **Only these** with an **Allowed connectors** list, or **Any connector**. These two are examples, so check the **Applies to** value of settings in other categories as well.